**Someone told me Compliance API activity logs lag by hours and get purged after a few months. True?**

Both claims are off. Activities in the Compliance API Activity Feed are retained for 6 years. For freshness, the general rule is that an activity becomes queryable within 1 minute of occurring. Two exceptions exist. Some activities of type `ccr_session_deleted` take longer to show up, and Security posture activities can take longer too. If one of those is missing from a query that you ran a minute or two after the event, it may not have arrived yet. Activities outside those two exceptions follow the 1-minute rule.